On a laptop, the parking-garage operator's complaint sorter works. In staging, the Python process dies at startup with a `KeyError`, before it has signed in through Okta or contacted the Claude API. The deployment settings are missing something.

The sorter follows the Python pattern for Workload Identity Federation (WIF) with Okta, which reads five environment variables. `OKTA_ISSUER` forms the token URL, `f"{os.environ['OKTA_ISSUER']}/v1/token"`. The remaining four fill arguments of the Anthropic Python SDK's `WorkloadIdentityCredentials`:

```python
federation_rule_id=os.environ["ANTHROPIC_FEDERATION_RULE_ID"],
organization_id=os.environ["ANTHROPIC_ORGANIZATION_ID"],
service_account_id=os.environ["ANTHROPIC_SERVICE_ACCOUNT_ID"],
workspace_id=os.environ.get("ANTHROPIC_WORKSPACE_ID"),
```

Four variables are read with `os.environ[...]`, and Python raises `KeyError` when one of those is unset: `OKTA_ISSUER`, `ANTHROPIC_FEDERATION_RULE_ID`, `ANTHROPIC_ORGANIZATION_ID` and `ANTHROPIC_SERVICE_ACCOUNT_ID`. Only `ANTHROPIC_WORKSPACE_ID` goes through `os.environ.get(...)`, which yields `None` when it is absent. A crash at client construction points to the rule, organization or service account variable, because `OKTA_ISSUER` is read inside the token-fetching function.